**Q: Someone uploads a workbook full of text boxes and slicers and asks Claude for a small edit. How does Anthropic's xlsx skill keep those from being lost?**

It asks for a check before any save. Anthropic's xlsx skill warns that saving an uploaded workbook with openpyxl drops its text boxes, shapes and slicers. Claude is therefore told to look in two places inside the file first. It searches `xl/drawings/` for `<xdr:sp `, with the trailing space included in the search string, and it looks for an `xl/slicers/` part.

If either turns up, the skill gives Claude two options: tell the user, or edit the sheet XML directly.